**monday.com connector: workspace, folder, agent and timeline tools**

The monday.com connector in the Claude marketplace includes five underscore-named tools for workspaces, folders, objects and agents: `create_workspace`, `list_workspaces`, `create_folder`, `move_object` and `manage_agent`. It also has three tools whose names use hyphens instead of underscores:

- `create-sequence`
- `get-timeline-items`
- `create-timeline-item`

All eight appear in the tool list of the monday.com marketplace listing.